Phrases about audio rooms, such as "twitter spaces", "clubhouse alternative" and "audio-only room", sit alongside feature phrases like "screen sharing" and "virtual background" in one trigger list of the partner-built Zoom plugin for Claude. The same list covers general video wording ("video session", "video chat", "video call", "video conferencing") and build wording ("custom video", "custom video ui", "build video app", "video sdk", "native video sdk"). All fourteen triggers belong to the Zoom Video SDK reference skill, `build-zoom-video-sdk-app`, in Anthropic's knowledge-work-plugins repository.